**Closing the laptop without stopping the work**

Someone who hands Claude a long task, shuts the laptop, and later wants to pick up that same session on a different surface is relying on how Claude Cowork hosts its tasks. Execution happens in an isolated environment on Anthropic's servers instead of on the person's machine. Sessions and files are stored with the Claude account, which is why a Cowork session remains reachable from any surface and keeps progressing while the computer is shut.